**Short glossary for readers of the Claude Mythos 5 model reference**

**Claude Mythos 5.** A model released on June 9, 2026, with the Claude API ID `claude-mythos-5`. It is the same model as Claude Fable 5, with the same specifications and pricing, but only organizations verified through Anthropic's verification programs can use it. Claude Mythos 5.2 is the current Mythos model.

**Lifecycle status.** The stage that a model has reached, such as "Active (verification required)" for Claude Mythos 5. Claude Platform tracks this status for every Claude model on one page, "Model deprecations": https://platform.claude.com/docs/en/about-claude/model-deprecations.

**Model ID.** The string that identifies a model on a platform. It can vary: Claude Mythos 5 is `claude-mythos-5` on the Claude API and Microsoft Foundry, and `anthropic.claude-mythos-5` on Amazon Bedrock.

**Aliases and pinned snapshots.** Two topics that Claude Platform explains together with model IDs. How all three work is the subject of "Model IDs and versioning", at https://platform.claude.com/docs/en/about-claude/models/model-ids-and-versions.

**System card.** The document that reports on a model's safety. For Claude Mythos 5 it deals with two subjects, safety evaluations and deployment decisions. The card is shared: a single document at https://www.anthropic.com/claude-fable-5-mythos-5-system-card covers both Claude Fable 5 and Claude Mythos 5.

**Verification program.** The route to access for Claude Mythos 5. An organization applies to the program that covers its use case; the Cyber Verification Program is one example.